A property management firm has two internal tool servers that it wants staff to use from Claude. The maintenance-ticket server makes users sign in through the company's login service, which lives inside the network. The inventory server is a quick prototype with no sign-in at all.

An MCP tunnel in Claude Enterprise reaches internal servers through routes, which pair a name with an internal URL. Routes should point only to MCP servers that require OAuth and, when sign-in needs it, to their authorization server. The inventory prototype gets no route until it requires OAuth.

The ticket server qualifies, and its login service needs a route too. An authorization server requires its own route for OAuth sign-in through a tunnel in two cases: it is inside your network, or its source-IP allowlist blocks Anthropic. The firm's login service meets the first condition.